**Planning for spend beyond the cap**

Suppose you want a Claude Managed Agents (beta) session to stay near $5, so you set an amount of "500", which is in cents. The list cost can still pass that figure when the agent has work in progress at the moment the cap is hit, because open work is able to go on. This applies to sessions created with async tools enabled, in which scripts written by the agent make tool calls while other work proceeds. The limit involved is the session budget, and under async tools it doesn't guarantee a maximum cost.